**Why isn't security-guidance running in my Claude Code cloud session?**

*I picked "user scope" when I installed it, which I took to mean it follows my account everywhere. It works fine in my terminal.*

User scope is narrower than that. Choosing **Install for you (user scope)** makes the security-guidance plugin load in every new local session you start on the machine where you installed it. A Claude Code cloud session doesn't load plugins from your user settings, so that install has no effect there. This is why your terminal sessions get the plugin's security reviews and the cloud session doesn't. Plugins that an organization distributes through managed settings are a separate topic from your personal install.